**Glossary: names you meet when connecting Python to the Claude API**

**`anthropic`.** The package name of the Anthropic Python SDK. Running `pip install anthropic` installs it, and `import anthropic` makes both of its client classes available.

**`anthropic.Anthropic`.** The synchronous client, created with `anthropic.Anthropic()`.

**`anthropic.AsyncAnthropic`.** The asynchronous counterpart, created with `anthropic.AsyncAnthropic()` and shipped in the same package.

**`ANTHROPIC_API_KEY`.** An environment variable from which the client can read its credentials, so that no key appears in the program text.

**`ANTHROPIC_AUTH_TOKEN`.** A second environment variable that the client accepts as a source of credentials.

**`ant auth login`.** A command whose profile is the third place where a client built without arguments can find credentials.

**`anthropic-workspace-id`.** A request header that identifies a workspace by an ID shaped like `wrkspc_...`. It is for API keys that are not scoped to one workspace. In Python it goes into the `default_headers` argument of the client:

```python
import anthropic

client = anthropic.Anthropic(
    default_headers={"anthropic-workspace-id": "wrkspc_..."}
)
```

**Backend.** The HTTP library that carries the client's requests. The async client can run on either of the two backends listed next.

**httpx2.** The backend that the async client uses when nothing else is chosen.

**aiohttp.** The alternative backend for the async client, intended for async workloads with high concurrency, meaning many requests in flight at once.

**`anthropic[aiohttp]`.** The package extra that must be installed before the aiohttp backend can be used.